On a busy afternoon, an agent at an electronics seller has a caller on hold while she clicks through manuals and several unrelated applications to find one answer. The queue behind the caller keeps growing. Her supervisor sees two problems at once: the hard requests take too much digging, and the people waiting get nothing in the meantime.

Amazon Q in Connect, the Claude-powered customer service assistant of Amazon Connect, addresses these two challenges. One is helping agents handle complex support requests efficiently while maintaining quality. The other is giving end-customers immediate answers without long wait times. Anthropic's case study on the product describes the same pressure on support teams, noting that agents spend significant time searching through documentation and disparate applications while customers wait for answers.